Does it matter who manages Claude Models on Google Cloud when an application needs a fixed thinking budget? For availability status it doesn't: the Anthropic managed and Google managed offerings both list the feature as stable. So do Amazon Bedrock, Amazon Bedrock (bedrock-runtime), Claude Platform on AWS, Microsoft Foundry and the Claude API. The feature, deprecated and set with `budget_tokens` on supported models, is extended thinking.